# Runbook: changing a system prompt while Claude Sonnet 5.6 chats are open

**Situation.** A chat service moved from Claude Sonnet 4.5 to Claude Sonnet 5.6 on the Messages API. It used to prefill the last assistant turn to skip preambles. Claude Sonnet 5.6 rejects that with a 400 error (`This model does not support assistant message prefill. The conversation must end with a user message.`), so the prefill was deleted. Its replacement, a system prompt line asking for a direct answer, shipped later, when open chats already held thinking blocks from Claude Sonnet 5.6.

**Risk.** Whenever a thinking block is sent back, the API runs a prefix check: the system prompt, tools, and earlier messages must be unchanged. By default, a failure returns a "bound to a different conversation" 400 error.

**Steps when the edit to an open chat can't be avoided:**

1. Add the beta header `thinking-binding-controls-2026-08-01`.
2. Set `prefix_mismatch_behavior` to `"drop_block"`, and keep sending it until that conversation ends.

```json
{
  "model": "claude-sonnet-5-6",
  "max_tokens": 16000,
  "thinking": {
    "type": "adaptive",
    "block_binding": { "prefix_mismatch_behavior": "drop_block" }
  },
  "messages": [{ "role": "user", "content": "..." }]
}
```

3. Inspect `input_transformations`, a top-level array in the response. The API removes the failing thinking blocks and records them there. Java and PHP call it `inputTransformations`; C# and Go call it `InputTransformations`.
4. Watch output usage. Dropped blocks can raise output tokens, which makes this setting a stopgap.

**Other prefills in the same service.** One that fixed the output format becomes structured outputs, with schema keywords and response handling updated. For classification, tools with enum fields are an alternative.